**Field trimming in `get_transaction` and `hybrid_search_similar_frauds`**

`get_transaction` and `hybrid_search_similar_frauds`, two custom tools of the Claude Cookbook fraud review agent (Claude Managed Agents with MongoDB Atlas), return reduced documents from their Python handlers. The first removes the `embedding` and `_id` fields from the transaction. The second passes each precedent through `_pick_fields`, which keeps seven fields when they are present:

```python
def _pick_fields(candidate):
    keep = ("transaction_id", "text", "amount", "sender", "recipient", "decision", "score")
    return _jsonable({k: candidate[k] for k in keep if k in candidate})
```

Here `_jsonable` is the cookbook's helper that converts MongoDB values into JSON-safe types.